A junior analyst at an investment bank has finished the operating half of a peer comparison spreadsheet and is unsure which columns should open the valuation half. The comps-analysis skill, part of the market-researcher plugin in Anthropic's financial-services GitHub repository, has Claude begin the valuation section of a comparable company analysis with six core columns:

1. Company, in the same order as the operating section
2. Market Cap, the current market valuation
3. Enterprise Value (EV), which is Market Cap ± Net Debt/Cash
4. EV/Revenue, how much the market pays per dollar of sales
5. EV/EBITDA, how much the market pays per dollar of earnings, where EBITDA is earnings before interest, tax, depreciation and amortization
6. P/E Ratio, price relative to net earnings

The skill treats these six as the starting point, and optional metrics are chosen afterward according to context.